Storage cleanup day at a theatre company: the developer notices that a season-planning conversation exists twice in the production archive, once as a chat and once as a cloud session, and prepares to drop one copy.

The overlap is expected in the Compliance API, available to Claude Enterprise organizations. A chat in the unified Claude experience is retrieved through the chat endpoints (Get chat messages), which include the part that ran in the cloud. The sessions such a chat continues in are also returned by `GET /v1/compliance/apps/sessions/remote` with `product_surface` of `cowork_remote`. Exporting both puts most of that work in the archive twice.

The copies are not identical, and each can hold content the other lacks, so both should stay. The chat and remote session endpoints use the same Compliance Access Key and `read:compliance_user_data` scope.